**Prescriptive instructions in an Agent Skill**

Prescriptive instructions tell the agent exactly what to do. An Agent Skill should use them in three situations: when operations are fragile, when consistency matters, or when a specific sequence must be followed. A database migration section shows the style, since it supplies the precise command and forbids any change to it:

````markdown
## Database migration

Run exactly this sequence:

```bash
python scripts/migrate.py --verify --backup
```

Do not modify the command or add additional flags.
````